Developers whose Zoom CoBrowse SDK integration misbehaves can find quick diagnostics and symptom-and-fix guidance in one troubleshooting file. Its entries cover stale documentation links, confusion over who creates a session, mismatched PINs, agent desk error `30308` and plain HTML/Express setups. The file is called "Common Issues" and belongs to the cobrowse-sdk skill of the Zoom plugin, a partner-built Claude plugin in the anthropics/knowledge-work-plugins repository on GitHub.